**What Claude works from after resuming a compacted session**

When a Claude Code session was compacted before you left it, Claude picks up from the most recent compaction's summary, plus whatever messages that compaction did not summarize, plus all later messages. This applies when the conversation is loaded from its transcript, as with `claude --continue`. It is the compacted case of a general rule: a resumed session brings back messages, tool calls and results, which together are its conversation history.